# Three Dates in August 2026: How a Week of Claude Platform Releases Unfolded

Between August 19 and August 26, 2026, features on the Claude Platform matured in stages, and the date often determines what was available where.

**August 19** brought the computer use tool out of beta on the Claude API under the name `computer_toolset_20260801`. It required no beta header, accepted batch actions (several actions in one turn), enabled `zoom` by default, and took per-member configuration through `configs`. Teams on `computer_20251124` could stay on the earlier beta versions, which remained available, but upgrading changed both the request shape and tool handling. That toolset and the new `browser_toolset_20260801` worked with five models: Claude Fable 5, Claude Mythos 5, Claude Opus 5, Claude Sonnet 5, and Claude Opus 4.8. The Claude Console also received a redesigned session viewer, with a timeline minimap, a transcript grouped by model request, and an Inspector panel covering session details and cost, raw events, per-tool statistics, mounted resources, and per-thread activity.

**August 20** extended both toolsets to Google Cloud for the same five models, using the same `tools` entries as on the Claude API.

**August 26** concerned administration. The Admin API appeared under `client.beta.organization` in the Python, TypeScript, C#, Go, Java, PHP, and Ruby SDKs and in the `ant` CLI, which read an Admin API key from `ANTHROPIC_API_KEY` or an `org:admin` OAuth token from `ANTHROPIC_AUTH_TOKEN`. The Compliance API session endpoints left beta for Cowork and Claude Code sessions. Its local session endpoints gained Claude Science and Claude for Microsoft 365 (Excel, PowerPoint, Word, Outlook) transcripts, in beta for Claude Enterprise organizations, using the existing Compliance Access Key and the `read:compliance_user_data` scope.